**When role configuration blocks an MCP connector before any exchange**

An organization's role configuration can grant no scopes at all on an MCP connector. If a user then tries to obtain an access token for that server through enterprise managed authorization (auto-connect), the request is turned away without a token exchange ever being attempted. The Claude Compliance API still records the refusal: `GET /v1/compliance/activities` returns a `mcp_server_managed_auth_token_exchanged` activity whose failure classification points to the role setup rather than to a rejection by the authorization server or identity provider. That classification is the `error_type` value "connector_scope_not_granted".